Ravi is porting a collector-registration script from the direct Claude API to his company's AWS setup. He has already changed the host and replaced the Bearer token with AWS signing, and he is checking whether any header is still missing.

The Claude Platform on AWS request for creating a telemetry destination, an OpenTelemetry endpoint registered for the organization, sends one header that the `api.anthropic.com` version doesn't: `anthropic-workspace-id`. Besides the SigV4 signing options and `x-amz-security-token`, the request carries these headers:

```bash
-H 'Content-Type: application/json' \
-H 'anthropic-version: 2026-10-21' \
-H "anthropic-workspace-id: $ANTHROPIC_AWS_WORKSPACE_ID"
```

Ravi sets `ANTHROPIC_AWS_WORKSPACE_ID` in the script's environment. Which workspaces the destination covers is still chosen in the JSON body, where `"workspaces": {"type": "all"}` covers every workspace of the organization.